A journaling app has a Swift client written against Apple's `LanguageModelSession` API and a backend written against the OpenAI SDK. Its developer wants to use Claude in both places and would prefer to keep working with the interfaces the code already calls.

Anthropic's libraries and integrations address this case: they expose Claude through another framework's API surface. For the Swift client, there is the Apple Foundation Models package, a Swift package for Apple's `LanguageModelSession` API. For the backend, OpenAI SDK compatibility lets the code use Claude through the OpenAI SDK surface. These libraries and integrations are not general-purpose Messages API clients. If the developer wants such a client for the backend, the choice is one of Anthropic's client SDKs, available for Python, TypeScript, C#, Go, Java, PHP, Ruby and Rust (in beta).